In the config of a climbing gym's route announcement bot, the Slack permissions are a Ruby array and the app's identifier, digits with a dot in the middle, looks like a decimal number. The developer is moving these values into the agent's stored login.

The destination is the `refresh` hash of an `mcp_oauth` credential, the OAuth login for an MCP server kept in a Claude Managed Agents vault. For Slack in the Ruby SDK, both values are written as strings. The `scope` is a single string with a space between permissions, and `client_id` is quoted:

```ruby
refresh = {
  token_endpoint: "https://slack.com/api/oauth.v2.access",
  client_id: "1234567890.0987654321",
  scope: "channels:read chat:write",
  refresh_token: "xoxe-1-...",
  token_endpoint_auth: {
    type: "client_secret_post",
    client_secret: "abc123..."
  }
}
```

So `channels:read` and `chat:write` become `"channels:read chat:write"`. The hash goes under the `refresh` key of the `auth` argument to `client.beta.vaults.credentials.create`.